SDK JWT signatures authenticate Zoom's Meeting SDK and Video SDK. The Zoom plugin's authentication reference, in Anthropic's knowledge-work-plugins repository, makes two recommendations about their timestamps. The expiry value, `exp`, should be set about 10 seconds after the signature is generated. The issued-at value, `iat`, should be set 2 hours in the past if `exp - iat >= 2 hours` is required.